**Browsing files in an SSH session in Claude Desktop's Code tab: possible?**

Yes. Claude Desktop v1.12603.1 (2026-06-11) brought the Files panel to both remote and SSH Code sessions. The Files panel lets you search the session's files and open any result in the file viewer. The same release also put a Show in Files button in the file viewer, which links the viewer back to the Files panel. If you're connected over SSH and don't see the panel, check whether your Claude Desktop version is older than v1.12603.1, since that release introduced it for these session types.